**Building a tutor bot whose sessions run very long. What happens to the first summary when it's time for another one?**

It gets folded into the new one. With on-demand compaction in the Claude API (beta, header `compact-2026-09-04`), a history that already begins with a `compaction` block can be compacted again. Send it as it stands, old block first and later turns after it, with `"compaction": {"type": "summarize"}`. The block that comes back summarizes the old summary and everything following it.

From that point, send only the newest block. Replace the old block and the turns you just submitted with the returned assistant message, since every later request must carry exactly one `compaction` block. As with the first round, the conversation must still fit the model's context window when you ask.